A plumber reviewing his monthly content notices that his social posts came with graphics but his customer emails arrived as words alone. That is by design in the social-content-engine skill of Anthropic's small-business plugin: emails are text-only, and Canva is entirely out of scope for the email path. The skill's gotchas file gives two reasons. Canva email-template autofill produces placeholder graphics, such as stock landscapes and blank rectangles, in service-grid tiles, and variation thumbnails fail to render in chat. Generating even one Canva email design breaks the rule. Softer variations are forbidden as well, including "I'll generate the email template just to give you a visual reference" and "I found an email template that might work, want to preview it?"